An automated test for an interior-design studio's assistant keeps failing. The test attaches the studio's Notion server, sends "how do Notion databases work?" to `claude-sonnet-5-6`, and asserts that a tool was used. A sensible explanation comes back with no tool call.

The assertion is wrong, and the connection is not at fault. The server is attached through the MCP connector, the beta Messages API feature for remote Model Context Protocol (MCP) servers. Claude, including `claude-sonnet-5-6`, does not call an MCP tool for general knowledge questions about a connected service, and a question about how Notion databases work is answered directly.

A better test prompt asks for the workspace's own content. "What's in my Projects database?" triggers the tool. The developer can keep both prompts as a pair, expecting no tool call for the first and a tool call for the second.